A tooling developer sees that her session sometimes re-processes content that was already cached, and she has been guessing at the reason. Claude Code reports timing and diagnosis in the `prompt_cache` object sent to a status line script on stdin:

```json
"last_miss_at": 1738425230,
"last_miss_cause": {
  "causes": ["tools_changed"],
  "tools_added": 2,
  "tools_removed": 0
},
"miss_causes": {
  "tools_changed": 2
}
```

`last_miss_at` is when the last miss happened, in epoch seconds, and is `null` while the session has no misses. `last_miss_cause` is what Claude Code identified as the likely cause of that miss; it is `null` until the first miss or when no cause was identified. `miss_causes` counts this session's diagnosed misses under the same cause names. The `prompt_cache` object needs v2.1.251 or later, while `last_miss_cause` and `miss_causes` need v2.1.260 or later.